**My script has always read `filename` from `claude_file_exported` events. How do I get the name now?**

Stop reading that field. In the Compliance API activity feed (`GET /v1/compliance/activities`), `filename` on a `claude_file_exported` activity is deprecated and no longer populated. The replacement is a lookup: where the activity includes `claude_file_id`, resolve the name through the Compliance API files endpoint.

The lookup won't work for every export. Sandbox and desktop exports carry no file ID, which leaves nothing to pass to the files endpoint. Have your script check for `claude_file_id` first, and let it handle an export with no ID without treating the missing name as an error.